A release-tracking assistant for a game studio has a Jira tool server attached. The developer has started writing keyword rules that decide when Jira should be searched, because he assumes users must name the tool before anything happens.

With the MCP connector, a beta Messages API feature for remote Model Context Protocol (MCP) servers, those rules are unnecessary. On a supported model such as `claude-opus-5-6`, Claude calls a connected server's tool when the user's request maps to that tool's described capability. The mapping can be explicit, as in "search Jira for open bugs". It can also be implicit: "what's blocking the release?" leads to a call when a Jira server is attached. If the developer wants tools called more or less readily, the system prompt is the place to steer that behavior.